Jarred Sumner, the creator of Bun, was the speaker for the session on rewriting Bun in Rust at Code w/ Claude 2026 Tokyo. His talk covered two questions: why his team rewrote Bun to Rust, and how they carried the rewrite out. The method he walked through was the use of dynamic workflows in Claude Code.